**Drawing the tree of who started whom**

For a support dashboard, Amara wants to show which piece of agent work launched which other piece, with the main one at the top. Her first attempt sorted records by creation time and guessed that the earliest was the root.

Managed Agents, in beta on the Claude API, records this relationship directly. A session thread is an execution thread within a session, and each session has one primary thread plus zero or more child threads. On the thread object (`BetaManagedAgentsSessionThread`, which the Archive Session Thread endpoint returns), `parent_thread_id` names the thread that spawned this one. It is null for the primary thread.

Amara can therefore treat the thread whose `parent_thread_id` is null as the root and attach every other thread to the thread whose `id` matches its `parent_thread_id`. A session with no child threads produces a tree with a single node.